**Q: We're on Claude Platform on AWS. Which actions switch on Access Transparency there, and can I see where it has already happened?**

Two actions do it on Claude Platform on AWS: turning on Enterprise Frontier Safeguards (EFS, a beta feature) for a workspace, or attaching a customer-managed key to that workspace. Access Transparency, which records Anthropic personnel access to the data it covers, then turns on for that one workspace. You can't turn it off afterward, so decide before taking either step.

For a list of the organizations and workspaces that already have it, ask your Anthropic account team. One exception applies to companies that offer EFS to their customers: the organization carrying the customers' traffic follows different Access Transparency rules, and only that organization does.